**The last frame of an MCP event stream**

JSON-RPC requires a response to every request, including the long-lived `events/stream` push request of the Model Context Protocol Events extension (SEP-3415, created 2026-10-05). All meaningful content arrives earlier as notifications, so that response is empty apart from `resultType` set to `"complete"` and the subscription ID in `_meta`. It may never arrive, and a client MUST NOT rely on it: a Streamable HTTP server writes it only for a close it starts itself, and a stdio server chooses whether to send it. This result mirrors `SubscriptionsListenResult` and is named `StreamEventsResult`.